To give employees who come to Claude Cowork later a leg up, Anthropic recommends starting with champions. The order matters in its advice: let those champions have room to build first, and provision what they made afterward, so the people who arrive next benefit from it. Anthropic makes this recommendation in its guide "Deploying Claude across your organization."